**A note to a new teammate on the weather bot's main loop (Claude API, Go SDK)**

Your first task touches the code where the bot streams answers while calling tools, so here is what you will find there. Streaming with tools is a beta feature of the Claude API Go SDK, which is why the call goes through `client.Beta.Messages`. We use the streaming tool runner, and it takes two chores off our hands: it builds each message and it runs that message's tool calls.

```go
runner := client.Beta.Messages.NewToolRunnerStreaming(tools, anthropic.BetaToolRunnerParams{BetaMessageNewParams: params, MaxIterations: 5})
for events, err := range runner.AllStreaming(ctx) {
    if err != nil { log.Fatal(err) }
    for event, err := range events {
        if err != nil { log.Fatal(err) }
        fmt.Print(event.Delta.Text)
    }
}
message := runner.LastMessage()
```

When you add a tool, append it to `tools`. That variable is a `[]anthropic.BetaTool` and goes in as the first argument, apart from the request params. To change the request itself, edit `params`, a `BetaMessageNewParams` that we place in the `BetaMessageNewParams` field of `anthropic.BetaToolRunnerParams`. `MaxIterations` is not inside `params`; it is a neighbouring field of the runner params, and ours is 5.

Please keep both `if err != nil` lines. The outer `range` hands back an error alongside `events`, and the inner `range` hands back another alongside each `event`.

You may notice that we print without looking at the event type. That is deliberate: `event.Delta.Text` has content only for a text delta and is empty otherwise. After both loops finish, `runner.LastMessage()` supplies the last message, so you don't need to assemble it yourself.